**Copy edit: the screen shown before sending a customer to approve Linked billing**

An app that uses Linked billing, a beta feature of Claude Platform OAuth through which a customer's Claude organization pays for the app's Claude usage, often shows a short screen before redirecting. Here is one draft with the editor's notes.

*Draft:* "Connect Claude billing right here in our app. Anyone on your team can do it. We'll log you in with your work account, and usage is charged at our rates."

*"Right here in our app."* This misleads. Approving the app, setting a spend cap for it and unlinking it all happen on Anthropic's pages, and Anthropic emails customers about the connection. Tell people that they are leaving for `auth.claude.com`.

*"Anyone on your team."* The approver must hold the Admin or Billing role in the organization being linked.

*"We'll log you in with your work account."* The app can't promise this. The approval page uses the Claude account already signed in to the browser and offers only that account's organizations. Sending `login_hint` or `prompt=select_account`, two OpenID Connect parameters, has no effect on which account is used. The page does display the signed-in account and lets the person switch, so point them to that.

*"At our rates."* The rates are the linked organization's own. The **How it works** screen says so before the person clicks **Continue**, and our wording shouldn't contradict it.

*Revision:* "Next, you'll go to Claude's approval page. You need the Admin or Billing role in your company's Claude organization. Check the account displayed there and switch if it's a personal one. Your organization pays for this usage at its own rates."